**Q: Order of operations for a Custom UI app on the Zoom Meeting SDK for Windows?**

The Custom UI example in the Zoom plugin (in Anthropic's knowledge-work-plugins repository) uses this sequence:

```
InitSDK (with ENABLE_CUSTOMIZED_UI_FLAG)
  -> AuthSDK (JWT)
    -> JoinMeeting
      -> OnConnecting: Create window + CustomUIMgr + VideoContainer
        -> OnInMeeting: Create video elements + subscribe to participants
          -> Message loop (window events + SDK callbacks)
            -> OnEnded: Destroy everything
```

The SDK is initialized with the Custom UI flag, authenticated with a JWT, and then told to join. While the meeting is connecting, the app builds its window, the Custom UI manager and the video container. After it is in the meeting, it creates the video elements and subscribes them to participants. A message loop handles both window events and SDK callbacks until the meeting ends, when everything is destroyed.